A customer has asked an enterprise support rep when a feature will ship and whether it will cost extra. The rep needs an answer she can send and suspects a colleague said something different last quarter.

The customer-research skill in Anthropic's customer-support plugin adds four steps when research is meant to answer a customer question. Claude flags an answer that involves product roadmap, pricing, legal or security topics that may need review; her question touches both roadmap and pricing. Claude notes if the answer differs from what may have been communicated previously, which covers her concern about last quarter. It suggests appropriate caveats for the customer-facing response. Finally it offers to write the reply, with the wording: "Want me to draft a response to the customer based on these findings?"